**Q: If a multi-stage slash command in Claude Code dies at the build step, the user has to rerun everything from the top, right?**

Not if the command records its progress. The plugin-dev plugin's command-development skill, in `anthropics/claude-plugins-official`, describes a "Checkpoint Recovery" pattern in its `advanced-workflows.md` reference. The command is split into checkpoints, which in the example are validation, build and deploy, and it appends a line to a log file after each step:

```markdown
## Checkpoint 2: Build
!`build.sh`
echo "checkpoint:build" >> .claude/deployment-checkpoints.log
```

The other two stages write `checkpoint:validation` and `checkpoint:deploy` to the same file, `.claude/deployment-checkpoints.log`. When any step fails, the example tells the user to resume with `/deployment-resume [last-successful-checkpoint]`, naming the last checkpoint that succeeded.